**Q: My team tried Claude Dashboards in October, and now colleagues keep mentioning Claude Data. Same thing with a new name?**

Yes, Claude Data is the renamed Claude Dashboards. Claude Dashboards launched in beta in October and let teams ask quick questions of their company's data in tools like Amazon Redshift, BigQuery, and ClickHouse. On November 10, 2026, Anthropic made it generally available and changed the name to Claude Data. The company's stated reason was that the way companies use their data is broader than dashboards, and that the product now covers how they work more broadly. Two of its features, certified queries and live sharing, were in beta at that release.